**The `scope` parameter in a remote MCP server's `WWW-Authenticate` header**

`scope`, placed in the `WWW-Authenticate` header of a remote MCP server's `401` response, controls which OAuth scopes Claude requests when a user signs in to the connector. The parameter can be left out. In that case Claude reads the server's protected resource metadata, the RFC 9728 JSON document that describes the MCP server, and requests the scopes advertised there in `scopes_supported`. The header parameter is the direct control, and `scopes_supported` in the protected resource metadata supplies the scopes only when the parameter is absent.